Before approving a settings change, a developer at a catering company lists what could break in her menu-planning agent. The change would stop Anthropic's staff from reviewing flagged content in the workspace, and the requester calls it harmless to running software.

For an agent built on Claude Managed Agents, the change has real effects. The setting is Anthropic Human Review on Claude Platform, under which a small Anthropic team can review what automated safety monitoring finds. Claude Managed Agents dreams don't run in any workspace with Anthropic Human Review off.

Sessions are at risk too: turning the setting off can stop both new and existing sessions. They run only if the organization uses Claude Platform directly, the workspace uses Enterprise Frontier Safeguards for the organization itself, and no user profile is attached. Keeping the agent in a workspace with Anthropic Human Review on avoids these limits.